A 403 error containing `requires data sharing` has a specific cause on Claude Models on Google Cloud (Google managed). It means the request went to Claude Opus 5.6 before data sharing with Anthropic had been enabled, and the error persists until that changes. One kind of project avoids it without enabling the setting: a project holding approval for zero data retention on Claude Opus 5.6.